The Message Batches API accepts requests that include the tool search tool. Tool search is the Claude API feature through which Claude looks through a catalog of tool names, descriptions, argument names and argument descriptions, then loads only the definitions it needs. A batched request can therefore list the search tool alongside tools marked `defer_loading: true`, the flag for definitions that load only once discovered.